The `k12-lesson-differentiation` skill in anthropics/k12-teacher-skills adapts an existing lesson into below, at and above proficiency-level tiers. For Mathematics it lists six available tools from the Learning Commons Knowledge Graph, the connector that gives Claude access to academic standards:

- `find_standard_statement`
- `find_standards_progression_from_standard`
- `find_misconceptions_for_standard`
- `find_learning_components_from_standard`
- `find_curriculum_lessons`
- `find_materials_for_lesson`

These tools are used in the skill's Step 2 when the Knowledge Graph connector is available.